Tuesday's release of an internal add-on broke something for the finance team, and the engineer on call wants members back on last week's build right away.

Update Plugin in the beta organization Plugins API on the Claude platform changes which stored version of an organization-owned Plugin is served to members, and rolling back to an earlier version is one use for it:

```
POST /v1/organizations/plugins/{plugin_id}
```

Before sending it, the engineer should understand the consequence. The call pins the served version. From then on, new uploads through this API are still stored, but they stop changing what members are served. Pinning cannot currently be undone, either through the API or in claude.ai. So a fixed build uploaded afterward will not go live by upload alone; the engineer would have to select that stored version with Update Plugin.